**`claude ultrareview` and workspace trust**

`claude ultrareview` was changed in Claude Code 2.1.309 to require workspace trust. On a terminal it asks, and otherwise it refuses. Scripts have two options: pass `--trust-workspace`, or set `CLAUDE_CODE_DISABLE_ULTRAREVIEW_TRUST_CHECK=1`. The flag takes no value, so a PR number or base branch goes before it.

```bash
claude ultrareview <PR number or base branch> --trust-workspace
```